**I asked Claude to switch models, but the footer shows the old one**

*Claude told me in our Slack thread that it was switching, yet the footer under that very reply lists the previous model. Did the switch fail?*

Probably not. In Claude Tag, the Slack integration on Team and Enterprise plans, each reply's footer names the model that handled it. Claude writes the acknowledgment before the switch takes effect, so that reply's footer still carries the previous model's name. Check the next reply: its footer is where the new model shows up. A failure looks different. When the session can't move to the model you named, Claude says so in that same reply to your request, so read its text as well as its footer.